A bioinformatics engineer joining a binder project wonders how much she can learn from the amino-acid sequences alone, before touching any structure file. In the Binder Gauntlet skill, which lives in Anthropic's anthropics/life-sciences repository and designs and checks de novo miniprotein binders, one bundled script covers that part. `scripts/sequence_profile.py` puts the sequence-only developability items into a single table: motif counts and positions, pI (isoelectric point) and net charge, hydrophobic and charged windows, candidate protease sites, A280 and cysteines. The table does not tell her whether a motif is exposed to solvent or lies in the binding interface. Exposure, interface membership and everything else that is structure-based are computed separately, following the skill's developability checks reference, from the designed or re-predicted complex model.